Daniel produces a local history podcast and plans each episode visually. Boxes and arrows are only part of what he works with, since an episode also involves old photographs, sound clips and documents. He wants to know whether a chat-based link to his Vani workspace has anything for such material.

Three of the tools that the Vani by Zoho plugin for Claude lists concern files and media: `createFile`, `createPicture` and `createAudio`. Tools are the named actions that the plugin provides. Judging by those names, Daniel's documents correspond to `createFile`, his photographs to `createPicture`, and his sound clips to `createAudio`.

The plugin's page in the Claude marketplace, at claude.com/marketplace/plugins/vani, presents the three by name, in the same list as diagram tools such as `createFlowchart` and `createMindmap`. Daniel can add the plugin from that page with "Add to Claude".